**Management believes a Purview label is baked into the document and can't be stripped, so our Inference hooks rule is airtight. What should I tell them?**

Tell them a Microsoft Purview sensitivity label is only text in the file. Anyone able to edit the file can change the label or remove it. A label rule on your AI security server catches mistakes, such as uploading the wrong document, but it won't stop a member who intends to get around it.

Two practices follow for Inference hooks file checks (beta, Claude Enterprise). Don't allow a file solely because no label turned up. And before relying on the rule, test it with files that your own organization labeled.